Developers moving a Claude request from Python or Ruby to PHP need to change one spelling: `max_tokens` becomes the camelCase named argument `maxTokens`. In the Anthropic PHP SDK, that argument travels beside `model` and `messages`, with the model given as `Model::CLAUDE_OPUS_5_6` from `Anthropic\Messages\Model`. All three are passed by name to `$client->messages->create()`, the Messages API method on an `Anthropic\Client` object.

```php
<?php
require 'vendor/autoload.php';

use Anthropic\Client;
use Anthropic\Messages\Model;

$client = new Client();
$message = $client->messages->create(
    model: Model::CLAUDE_OPUS_5_6,
    maxTokens: 1000,
    messages: [
        ['role' => 'user', 'content' => 'Explain solar panels briefly.'],
    ],
);
```